To publish a post in a Confluence space through the API, send four fields, `spaceId`, `status`, `title` and `body`, and leave out `parentId`, which this resource does not take. The call is `POST /api/v2/blogposts`. Anyone who already knows the page endpoints needs little else, since the confluence-api skill in Anthropic's claude-tag-plugins repository documents blog posts as pages under a different resource name: `GET /api/v2/blogposts` reuses the page list params, while `PUT` and `DELETE` on `/api/v2/blogposts/{id}` keep the page version rules.

```
POST /api/v2/blogposts
{"spaceId","status","title","body":{...}}
```